`exercise` is the script in Anthropic's Computer Toolset Quickstart that drives the computer toolset without a model or an API key. It sends the calls a model would send, through the entry point the tool runner uses, and prints each `tool_result` as the model would see it, with the screenshot's bytes elided. Six calls are answered: `screenshot`, a `left_click` at the screen's centre, `type`, `key`, `wait` and a second `screenshot`. Two are refused with `is_error`: a `left_click` one pixel off the screen, and `zoom`, which the driver leaves out. The script exits non-zero if any call comes back differently.

```bash
python exercise.py        # Python
npm run exercise          # TypeScript
```